Once its sample run is confirmed, the `tabular-review` skill in Anthropic's `corporate-legal` plugin fans the work out, assigning one sub-agent to each document and running them in parallel. Every cell in the resulting table carries four things: a value, a state, a verbatim quote from the document and the location of that quote. After the fan-out, the skill calls for a normalization pass that flags outliers and inconsistencies.